Claude Code connects to systems outside the terminal through five features, each fitted to a different kind of work. Channels, a research preview feature, push messages from non-Claude sources into a local session that is already running. Cloud sessions run tasks in a fresh cloud sandbox cloned from GitHub. Claude Tag spawns a cloud session from an `@Claude` mention in a channel or thread. A standard MCP server is something Claude queries during a task or whose events Claude subscribes to. Remote Control lets you drive your local session from claude.ai or the Claude mobile app.